**Our alerting keys on the diagnosis header. Will it fire when Claude Opus 5 discards thinking from Claude Fable 5.1?**

It won't. That header belongs to the prefix check, which tests whether earlier conversation history was edited. A downgrade is handled by a different test, the model check, which asks whether the current model reads blocks from the model that produced them. No diagnosis header accompanies it, and as of 2026-09-03 the status isn't a 400 either.

To alert on these drops, turn on the preserved-thinking beta header. The Claude API then reports each dropped block as:

```
{"type": "thinking_dropped", "reason": "model_binding_mismatch", "path": ...}
```

Match on that `reason` value. Without the beta header, the drop isn't reported.